When an organization blocks other accounts, standard Claude Desktop words its refusal according to what is disallowed. If an organization shown in the menu isn't permitted, the person sees "Restricted by your admin". If the account belongs to no allowed organization at all, logging out is the sole option, and the app displays "This account is not approved by your enterprise admin".